`/skill-doctor` is a Claude Code command that reports two things about each of your skills: how much it costs in context and how often it gets used. The report helps you find skills worth turning off. The command requires Claude Code v2.1.252 or later, and it also requires feature-flag fetching.

```text
/skill-doctor
```